**Q: Once the executives approve the AI budget, their part is basically done, isn't it?**

It isn't, according to Anthropic's Enterprise AI Transformation Guide. The guide calls executive alignment critical and says it extends beyond initial approval to ongoing support through inevitable implementation challenges. Leaders need to understand both sides of the picture. On the opportunity side, the guide cites PwC for the potential for 20-30% gains in productivity, speed to market and revenue. On the challenge side, it names substantial upfront investments, cultural resistance and organizational change barriers. Anthropic considers such alignment critical for any enterprise transformation, and particularly for adopting a technology as powerful as AI.